The portfolio-rebalance-review skill in Anthropic's Claude for Financial Advisors plugin supplies two verbatim lines that replace the report of saved portfolios when analytics are missing. If the advisor didn't agree to the save: "[platform]'s risk and stress-test analytics aren't in this review: they run only on a saved portfolio, and nothing was saved there without your OK." If the platform's security search failed: "[platform]'s risk and stress-test analytics aren't in this review: its security search failed, so no position could be keyed and nothing was saved." These lines are the only places the review says why the analytics are missing.